The default format of the privacy impact assessments (PIAs) drafted by the pia-generation skill is taken from a PIA the team has already written. During setup of Anthropic's privacy-legal plugin, Claude reads that reference document and records how it is organized: the headings of its sections, how deep the analysis runs and how risk statements are formatted. The claude-for-legal repository assigns this extraction to the `cold-start-interview` skill.